Draup for Sales, a read-only plugin in the Claude marketplace, has a group of account-level tools whose names begin with the prefix `accounts_`. An account is a single company that a seller is researching. Among the tools its listing names in this group are these seven:

```
accounts_customers_summary_v3
accounts_financials_forecast_v3
accounts_financials_revenue_by_region_post_v3
accounts_financials_revenue_rnd_timelines_v3
accounts_get_skills_architecture_v3
accounts_hiring_timeline_v3
accounts_talent_flow_workforce_trends_v3
```